**Numbers, please. Which executor gained from the advisor reminder, and by how much?**

Claude Haiku 4.5. In Anthropic's testing of the advisor tool (beta on the Claude API), a nudge raised task pass rates for Claude Haiku 4.5 executors by roughly 7 percentage points. The executor is the faster model that does the work, and the nudge is a user message reminding it to consult the stronger advisor model when it hasn't yet. With the nudge placed at turn 2, 98 percent of nudged Claude Haiku 4.5 attempts called the advisor immediately. The gain did not carry over to other executors: Sonnet pass rates showed no measurable change and Opus pass rates fell slightly. Measure when your executor first calls the advisor before adding the reminder.